**Returning to Fable 5.1 after a saved pick has moved**

Someone who chose Fable 5.1 in Claude Code and wants to return to it can run `/model claude-fable-5-1`. The command is needed because a saved pick of that model now moves to `fable`. Team and Enterprise users see the move only after their organization allows it, and Pro and Max users see it immediately. This behavior came with Claude Code 2.1.321, the version that also added Claude Fable 5.2 (`claude-fable-5-2`).